**Q: I came across Lawstronaut while browsing plugins for Claude. What is it?**

Lawstronaut is a plugin listed in the Claude marketplace. Its job is to connect Claude to the Lawstronaut MCP, a server for legal data. MCP stands for Model Context Protocol, and the listing describes this server as "a fast, developer-friendly Model Context Protocol server." Those adjectives are the listing's own wording. The server exposes a set of tools for legal material, among them `list_jurisdictions`, `list_documents` and `get_document_text`. On the marketplace page, the plugin has an "Add to Claude" link. The material it covers includes legislation, regulations and case law.